**Recipe: a Python test that catches library-supplied sampling parameters**

Use this recipe when an application needs Anthropic's text watermark, the mark carried by text from supported Claude models, and calls Claude Opus 4.6, Claude Sonnet 4.6, Claude Opus 4.5, Claude Sonnet 4.5, Claude Haiku 4.5, or Claude Opus 3 (model access on request) through a framework or client library.

On those models, a non-default `temperature` might result in text that lacks the watermark, and so might a non-default `top_p` or `top_k`. Searching your own files for these names isn't enough, because the library might set them for you. The object to test is the body that goes out to the Claude API.

Capture that body as a Python dictionary by whatever means your tooling offers, then pass it to this check:

```python
SAMPLING_PARAMETERS = ("temperature", "top_p", "top_k")

def assert_no_sampling_parameters(sent_body: dict) -> None:
    found = [name for name in SAMPLING_PARAMETERS if name in sent_body]
    assert not found, f"Remove from the request: {found}"
```

`assert_no_sampling_parameters` fails when a parameter is present at all, which matches the advice to omit the three.

When the check fails, open the library's settings and find where the named parameter is set. Remove every one of the three that the library supplies, capture a fresh request body, and run the check again. The settings and the outgoing body are the two places to inspect, so read through the settings even when one captured body passes.

Attach the test only to code paths whose output needs the watermark. Omitting `temperature`, `top_p`, and `top_k` is advice for that need, and it doesn't apply to a path that has no use for the watermark.